Yuki works on a shared lab workstation where she has signed in with a subscription, and a colleague once exported an API key. When Claude Code starts rejecting her requests with an authentication error, she begins searching through shell files to guess which identity is in use.

An authentication error in Claude Code means that it cannot prove who you are to the API. `Not logged in · Please run /login` and `Invalid API key · Fix external API key` are examples of this family. Instead of guessing, Yuki can type this in her session:

```text
/status
```

The `/status` command can be run at any time and shows which credential is currently active. That tells her whether Claude Code is using the credential she expects before she changes any file.